A project in Claude Cowork can hold the context for triaging non-disclosure agreements (NDAs). After you select a working folder containing your NDA playbook and standard mutual template through **+ Add folder** in the Claude desktop app, save it as a project. The playbook and template are then loaded once, and every inbound NDA runs against the same project knowledge. Claude continues to read from the folder and write the triage card back to it.